# Worked Example: A First Session with the Bio-Research Plugin

Suppose a researcher with single-cell RNA sequencing (scRNA-seq) data is new to the bio-research plugin from Anthropic's anthropics/knowledge-work-plugins repository. This is a case the plugin's `start` skill was written for. It sets up the bio-research environment and explores available tools, whether someone is getting oriented for the first time, checking which literature, drug-discovery or visualization MCP servers (data source and tool integrations) are connected, or surveying analysis skills ahead of a new project.

**Opening.** Following the skill, Claude first displays the welcome message. It calls the plugin "Your AI-powered research assistant for the life sciences" and says that it brings literature search, data analysis pipelines and scientific strategy together in one place.

**Skills survey.** After a check of the server connections, Claude lists the analysis skills. Two of them name single-cell data directly. Single-Cell RNA QC provides quality control for scRNA-seq data and uses MAD-based filtering. The scvi-tools skill offers deep learning for single-cell omics, including scVI, scANVI, totalVI and PeakVI.

**The closing question.** In the last step, Claude asks what the researcher is working on today and proposes five starting points: a literature review, analysis of sequencing data, drug discovery (compounds targeting a protein, or targets for a disease), data standardization to Allotrope format, and research strategy, meaning evaluation of a new project idea. The skill tells Claude to wait for an answer at this point.

**The reply.** The researcher picks one of the two suggested sequencing requests, "Run QC on my single-cell data", over the alternative, "Set up an RNA-seq pipeline". Claude's remaining instruction is to guide the researcher to the appropriate tools and skills, and Single-Cell RNA QC is the one whose description matches the request.